# How to verify a Claude Enterprise MCP tunnel on Helm after adding a forward proxy

These steps confirm that a Helm install of the MCP tunnel stack in Claude Enterprise is connected to Anthropic after you set up an HTTP forward proxy. The tunnel client is the container that connects outward to Anthropic, and the connect token is the credential it presents. The commands assume the install name `mcp-tunnel`, so substitute your own if it differs.

**1. List the gateway pods.**

```bash
kubectl -n mcp-tunnel get pods -l app.kubernetes.io/component=gateway
```

Read the `READY` column. Every pod should show `2/2`.

**2. Search the tunnel client's logs.**

```bash
kubectl -n mcp-tunnel logs -l app.kubernetes.io/component=gateway -c tunnel-client --prefix --tail=-1 |
  grep -E "relay authenticated|at capacity"
```

The filter keeps two kinds of line. A `relay authenticated` line is evidence that Anthropic accepted the connect token, and these lines should list your route names. An `at capacity` line should not show up at all.

**3. Judge the result.** The connection check passes only when all three conditions hold: `2/2` on each pod, your route names in the `relay authenticated` lines, and zero `at capacity` lines. Any other output needs troubleshooting of the connection before you move on.

**4. Make a tool call.** The log search is not the end of verification. Finish by testing the tunnel with a tool call.

This log check also passes for a client that bypasses the forward proxy. To see which path the client takes, use its `doctor` command.